**Extended thinking: benefits and trade-offs**

Extended thinking, the Claude API feature that lets Claude reason before its final response, brings three benefits. It gives better reasoning on complex tasks, increased accuracy on difficult problems and transparency into Claude's thought process. It also carries three trade-offs. Costs are higher because thinking tokens are paid for, latency increases because thinking takes time, and the application's code needs more complex response handling.